Players of a play-by-mail strategy game return to their AI advisor after long gaps. The developer enabled cache diagnostics, the opt-in Claude API feature (on platforms that have it) that compares a request with the previous one to explain a prompt-cache miss. Many responses come back with `diagnostics.cache_miss_reason.type` set to `previous_message_not_found`.

That value means no comparison was made. It has three typical causes:

- The previous request left out the `diagnostics` object.
- The previous request ran in another workspace.
- The previous request is too old.

For this game, age is a likely suspect when players have been away. The developer should also confirm that every request carries `diagnostics`, with `previous_message_id: null` on the first and the prior response's `id` after that, and that both requests run in the same workspace.